Recapping a standup, getting ready for a 1:1 meeting, or tracking down a decision made weeks earlier all call for Claude to have context from a user's meetings. These are the use cases named on the Claude marketplace listing for the Wispr Flow integration, which claims to supply that context. The same listing points new users to wisprflow.ai to begin with Wispr Flow.